By late season, the chats in a ski-resort trip concierge run long, and its Python backend needs one call that boils a guest's thread down.

On-demand compaction does this on the Claude API. It is in beta, so the Python SDK call goes through `client.beta.messages.create`:

```python
import anthropic

client = anthropic.Anthropic()

history = [
    {"role": "user", "content": "Suggest beginner runs for Saturday."},
    {"role": "assistant", "content": "Begin on the lower slopes in the morning."},
]

response = client.beta.messages.create(
    model="claude-opus-5-6",
    max_tokens=16000,
    betas=["compact-2026-09-04"],
    messages=history,
    compaction={"type": "summarize"},
)
print(response.stop_reason)
```

A completed summary prints `compaction`. The `max_tokens` value bounds the full call, any thinking included, and reaching it means no summary is returned. Claude Opus 5.6 writes long summaries, so 16,000 is the minimum to set for that model. At the `xhigh` or `max` effort level, the limit should be 64,000 or more and the response should be streamed.